**Asked:** Short version, please: what's the complete list of events that should end my read loop on a Claude Managed Agents session stream in Go?

**Answered:** There are two. `anthropic.BetaManagedAgentsSessionStatusTerminatedEvent` always ends it. `anthropic.BetaManagedAgentsSessionStatusIdleEvent` ends it conditionally, when `event.StopReason.Type` holds any value other than `"requires_action"`. That one stop reason means the session is waiting on you, so the loop continues. With `stream` returned by `client.Beta.Sessions.Events.StreamEvents` in the Anthropic Go SDK, both exits look like this:

```go
events:
for stream.Next() {
    switch event := stream.Current().AsAny().(type) {
    case anthropic.BetaManagedAgentsSessionStatusIdleEvent:
        if event.StopReason.Type != "requires_action" {
            break events
        }
    case anthropic.BetaManagedAgentsSessionStatusTerminatedEvent:
        break events
    }
}
if err := stream.Err(); err != nil {
    panic(err)
}
```

Agent messages, tool-use events and session error events all leave the loop running.